Two divisions of a media group, each with its own Anthropic organization, plan to place their buckets in one shared Google Cloud project where many analysts hold the Viewer role. The developer of a newsroom research tool assumes that everything in the buckets is unreadable to them.

For customer-owned storage in Enterprise Frontier Safeguards (EFS, in beta), that assumption is wrong. The bucket holds a workspace's Sealed Safety Data, but it is also prepared for Transcripts and Safety Case files, which aren't sealed. Anyone with the Viewer role on the project can download the objects in all its buckets, and whoever downloads those unsealed files can read them. People with the Editor or Owner role can also change or delete objects.

One project should serve more than one Anthropic organization only if that access is acceptable. The developer should review who holds these three roles before choosing the project.